**Q: A colleague told me the agent actually sees a memory store's description, so I shouldn't treat it as a private note to myself. True?**

Your colleague is right. The Anthropic Terraform provider's documentation for the `anthropic_beta_memory_stores` data source says that a store's `description` is included in the agent's system prompt when the store is attached, and it advises wording the text to be useful to the agent. The attribute is a free-text String describing what the store contains, up to 1,024 characters long. When no description has been set, it is an empty string. For key-value information meant for your own use, a store has a separate `metadata` map. The provider is in public beta.